**Q: My segment subtotals don't add up to the total. I assume that's an automatic fail on the `/validate-data` checklist?**

Not necessarily. In the calculation checks of the `/validate-data` skill, from the data plugin in Anthropic's knowledge-work-plugins repository, parts should add up to the whole where that is expected. If they don't, the checklist asks for an explanation of why, and gives overlap as an example of a reason.

Two neighbouring calculation checks cover joins and definitions. Join correctness means JOIN types are appropriate (INNER vs LEFT) and many-to-many joins haven't inflated counts. The metric definitions check means metrics match how stakeholders define them, with any deviations noted.